**Which blocks survive when you prune old turns?**

Consider a `run_tests` call on the Claude Messages API that got a running result, a progress update and eventually an outcome. Before the outcome is sent, none of these pieces may be pruned: the call and all of its results stay. After the call ends, check whether the update or the outcome remains in the history. If either does, the original call and the first running result have to remain too. Async tools set these rules for the `messages` array.